Getting a second attempt at a failed work item takes a single event in Claude Managed Agents (beta). The situation arises on self-hosted environments: a worker claimed the item, hit a failure such as a memory store that would not mount, and left the session in `idle`. Re-queuing the work lets the next worker claim try again, and the event that does so is `user.interrupt`. With the Python SDK:

```python
client.beta.sessions.events.send(session.id, events=[{"type": "user.interrupt"}])
```